# Diagnosing an export whose totals look too low

A Claude Enterprise team exports conversations through the Compliance API and finds fewer records than expected. These questions narrow down the cause.

**Does the job call only the local session endpoints for Claude in Chrome?** The browser extension, which offers Claude in a side panel, produces three kinds of conversation. The classic side panel and scheduled shortcuts (saved prompts that run on a schedule) run on the user's machine and yield local sessions marked `claude_in_chrome`. Side panel Cowork sessions in the cloud are remote sessions marked `cowork_remote`. Side panel chats in the unified Claude experience come from the chat endpoints. More than one kind can exist in an organization, so cover all three.

**Does it try to select only the extension's cloud conversations?** It cannot, because neither a remote session nor a chat has a field tying it to Claude in Chrome. Retrieve every `cowork_remote` session and every chat.

**Does it drop apparent duplicates?** A chat can carry on in a remote session, and each side may have content missing from the other. Keep both.

**Is HIPAA readiness enabled, or zero data retention (ZDR) in effect for those sessions?** Claude in Chrome's local sessions are not captured under either condition.

**How long passes between runs?** Retention can remove conversations before they are exported, and a remote session or chat that a user deletes no longer returns message content, so run the export regularly. User deletion does not explain a missing local session: once captured, it remains after the conversation or its scheduled shortcut is deleted.

**Are Claude Duet transcripts short?** These beta sessions (`claude_duet`) can gain messages with no change to `updated_at`. Refetch them periodically instead of waiting for the timestamp to move.